The Common Room plugin for Claude ships ten skills: `account-research`, `contact-research`, `call-prep`, `compose-outreach`, `prospect`, `watchlist`, `contact-actions`, `manager-report`, `roi-attribution` and `weekly-prep-brief`. They are triggered conversationally, which means the user describes what they want and Claude loads the right skill automatically. For example, "which of our champions changed jobs" brings up `watchlist`, and "prep me for a 1:1 with [rep]" brings up `manager-report`.